**PopHIVE: scope and origins of its public health data**

PopHIVE is a plugin in the Claude marketplace, listed at claude.com/marketplace/plugins/pophive, that supplies harmonized US public health surveillance data from the Yale School of Public Health. Its one-line description reads "Yale's harmonized US public health surveillance data."

The plugin takes questions in four subject areas, and its geographic reach is US states and counties. The first area is respiratory disease activity, which includes RSV, flu, COVID and measles. The second is chronic disease prevalence, with diabetes and obesity as the named conditions. Injury trends form the third area and cover overdose, firearm injury and heat illness. The fourth is childhood vaccination coverage.

These answers draw on several streams of data at once. According to the PopHIVE listing, its signals are synthesized from CDC systems, Epic Cosmos, wastewater monitoring, Google Health Trends "and more." The closing words mark those four inputs as a partial list.

The listing also makes one statement about the character of everything the plugin serves: "All data is public, aggregate, and de-identified." Aggregate data is reported as combined figures for groups, and de-identified data has had the details that identify individuals removed. The statement covers all of PopHIVE's data, so it applies equally to a county figure on obesity and a state figure on measles activity.